A writing assistant shows Claude's replies word by word and is tuned for quick answers. Its developer copies those request settings into a bulk job that scores thousands of saved essays, and validation errors come back.

The bulk job uses the Message Batches API, Claude Platform's feature for asynchronous processing of many Messages API requests, and two of the copied parameters are unsupported there. `stream: true` returns a validation error because batch results come back as a single file, not a stream. `speed`, the parameter for Fast mode, returns one too: Fast mode tunes synchronous latency, which doesn't apply to asynchronous batch processing.

The developer strips `stream: true` and `speed` from each essay request before adding it to the Message Batch, then reads the scores from the results file after processing ends.